**Q: I work at a hospital research site, not a drug company. Is the ClinicalTrials.gov connector for Claude any use to people like us?**

It suits site staff well. Clinical research coordinators, trial recruiters and research navigators use it to screen their institution's patient populations for trial eligibility and to find recruiting studies for referral programs. A typical prompt:

```
Find recruiting Phase 3 diabetes trials with HbA1c eligibility criteria between 7-10% for our Boston research site
```

Principal investigators and site coordinators have their own uses. They identify collaborating investigators at other institutions, see which sites are most active in a disease area, and verify investigators' qualifications and track records.